**Where Claude Code stores a style choice made by command or menu**

After you change the tone and format of Claude's responses through a command or a menu, Claude Code records the choice at the local project level, in `.claude/settings.local.json`. That file receives the value whether you ran `/output-style`, used the terminal's `/config` menu, or picked from the VS Code extension's menu. A settings file can also be edited directly, with no command or menu involved. The thing being saved in each case is the output style, the set of instructions that Claude follows for every response in a session.